**Condition for changing signing policies at run time**

Signing policies can be updated while a sandboxed command is running only if the signing hook exists, and the hook is installed only when the starting config contains a `credentials` block. Because the installed hook reads its policies on each request instead of capturing them, a new value applies from the next request. In the Anthropic Sandbox Runtime (`srt`) the key is `credentials.sigv4`, and the update arrives as a config line on the `--control-fd` channel.